**A product manager whose diagrams go unnoticed**

Mei added her team's specifications to a classic Claude project so every conversation could draw on them. The DOCX specs contain flow diagrams, and when she asks about one, the answer reflects only the surrounding paragraphs.

This follows from how classic projects handle content. Project files are processed through text extraction only, which means Claude pulls out the words. Multimodal PDFs are the exception. Claude analyzes visual elements alongside text in PDFs of 100 pages or fewer, so Mei can save a diagram-heavy spec as a PDF of that length and upload it.

Long files carry a second caution: additional token limits may apply depending on the length of the extracted content, even when a file meets the size limit. The new version of projects has different limits.